Priya maintains an MCP client that holds a connection open overnight, waiting for alerts. Some nights nothing arrives for hours, and she cannot tell whether nothing happened or the connection died. She wants to know which layer of MCP is meant to answer that.

SEP-3415, the MCP Events Extension (created 2026-10-05, status Final), records this as an open question. Distinguishing a quiet stream from a dead one is a transport concern, shared by `subscriptions/listen` and other long-lived requests, so it might belong in the core protocol. If the core protocol defines a keepalive with interval negotiation, the extension would defer to it for liveness. `notifications/events/heartbeat` would then stay only to advance the cursor (the opaque resume position) during quiet periods, which needs far less frequent messages.

Priya should treat that move as undecided in SEP-3415 and check the current MCP specification for changes made after finalization.